**The MCP extension stage meant for real-world trial**

Real usage reveals what a Model Context Protocol (MCP) extension needs to change, and one lifecycle stage exists to gather it. At that point the Core Maintainers are ready for implementers to try the design while it continues to iterate. What follows is becoming a Stable extension, promotion into the core specification, or archival. SEP-3392, the Extension Lifecycle proposal created 2026-09-25, calls this stage Beta.